# Troubleshooting: The Cache Line in My Claude Cost Forecast Is Twice Too High

**Symptom.** A spreadsheet built for Claude Sonnet 4.6 was reused to forecast Claude Sonnet 5.6. The input and output prices were updated, yet the line for prompt cache reads (input served from the prompt cache) comes out at double the correct amount.

**Cause.** The sheet computes a cache read as 10% of the base input price. That ratio is right for Claude Sonnet 4.6, where input is $3 per million tokens (MTok) and a cache read is $0.30 / MTok, but the ratio differs by model:

| Cache read, as share of base input | Models |
| :-- | :-- |
| 10% | Models such as Claude Sonnet 4.6 |
| 5% | Claude Opus 5.6, Opus 5.5, Sonnet 5.6, Sonnet 5.5 |
| 2.5% | Claude Fable 5.2, Mythos 5.2, Fable 5.1, Mythos 5.1 |

Claude Sonnet 5.6 charges $2 / MTok for input, so 5% gives $0.10 / MTok. The sheet produced $0.20.

**Fix.** Store the ratio per model instead of as one constant.

**Rows to verify in the Claude Sonnet 4.6 column.** Output is $15 / MTok, a 5-minute cache write is $3.75 / MTok and a 1-hour cache write is $6 / MTok. Batch API requests cost 50% less on both input and output.

**Rows to verify in the Claude Sonnet 5.6 column.** Output is $10 / MTok. The 1M-token context window and 128K max output match Claude Sonnet 4.6. Other values do not: adaptive thinking is always on, default effort is `medium` where Claude Sonnet 4.6 has `high`, and the knowledge cutoff is October 2026 instead of August 2025.